**Q: I'm fairly new to Claude Code. If one of my MCP servers drops in the middle of a session, I'd have to notice that on my own, right? Nothing tells me?**

That belief is out of date. Claude Code 2.1.273 added a notification for exactly this case: when an MCP server disconnects mid-session and automatic reconnection gives up, Claude Code tells you and points you at the `/mcp` command. The notification is tied to reconnection giving up, rather than to the disconnect alone.

The same release improved a related error. When an MCP server's sign-in expires partway through a session, the message was changed to explain how to re-authenticate, which is also done through `/mcp`.